**Storage and handling of Development Partner Program data**

The Development Partner Program is Anthropic's optional program in which eligible organizations share their Claude Code sessions to help improve Anthropic's services, including model training. Anthropic stores the data shared under this program securely for up to two years. Any of that data that is used for model training is not associated with other customer information.